Step 3 in the eval-driven procedure for reducing the cost of a Claude-powered app is the prompt hillclimb: a loop of editing the prompt and scoring each version on the app's eval. It runs on a frozen model, meaning the model choice has already been settled and no longer changes. The order matters because prompt wins do not transfer across models. A climb done while the model is still open to change is wasted effort.